An auction house runs a Python script in which an agent uploads lot descriptions and occasionally asks staff to okay a price change. The developer wants the script to end with the turn, without cutting an upload short and without waiting on a question that nobody will answer. The session runs on Claude Managed Agents with async tools, and the reference client gets both behaviors from one thread flag:

```python
# approvals
threading.Thread(target=confirm, args=(event,), daemon=True).start()
# custom tools
threading.Thread(target=run, args=(event,)).start()
```

`confirm` obtains a decision and sends the `user.tool_confirmation`. It runs in a daemon thread, so an unanswered approval doesn't hold up the exit. `run` executes the developer's custom tool and sends its result. It runs in a plain thread, so a tool in progress, such as the upload, finishes before the program exits.